The set of member tools that a Claude Messages API application must handle for browser use or computer use gains no additions while the dated `type` stays the same, because only a new dated `type` introduces new members. That string, such as `browser_toolset_20260801`, also determines the member names, so the entry carries no `name`. Names, descriptions and input schemas come from Anthropic, and execution of each call falls to your application. This kind of entry is a client toolset.